**Q: We've been a Haiku shop for ages, and I want to line up Anthropic's detailed write-ups version by version. Which ones mention Haiku?**

Three system cards, Anthropic's detailed model documentation, name a Claude Haiku model in the title. Two are dedicated to Haiku and one is shared:

| Model | Card | URL |
|---|---|---|
| Claude Haiku 5.5 | Claude Haiku 5.5 System Card | https://www.anthropic.com/document/claude-haiku-5-5-system-card |
| Claude Haiku 4.5 | Claude Haiku 4.5 System Card | https://www.anthropic.com/claude-haiku-4-5-system-card |
| Claude Haiku 3.5 | Claude Haiku 3.5 and Sonnet 3.5 System Card | https://www-cdn.anthropic.com/c7822cdc35ad788ec87e14b3a9d45010f1f86c38.pdf |

The last one documents Claude Sonnet 3.5 as well. Copy each link as written, because the three addresses take different forms: one has a `/document/` segment, one lacks it, and one is a PDF.